The support team at a bike retailer keeps its returns guide in a Claude project. One morning the guide reads differently, but Tomás, the operations engineer, finds no new upload and no deletion in the events he has been collecting.

He is watching the wrong types. When a document's content in a Claude project is replaced in place, the Compliance API activity feed (`GET /v1/compliance/activities`) records `claude_project_document_updated`, whose object is `ClaudeProjectDocumentUpdated`.

```
GET /v1/compliance/activities?activity_types[]=claude_project_document_updated
```

Each record has two required IDs: `claude_project_document_id` for the document whose content was replaced, and `claude_project_id` for the project that contains it. It can also carry an optional `filename` and an optional `inference_hooks_not_checked_reason`, which says why the new content was stored with no verdict from the Inference hooks endpoint. Tomás matches the guide by its document ID, since `filename` may be null or absent.